**Is the Web Component View runbook in the Zoom plugin something every skill has to ship with?**

No. The "Meeting SDK Web Component View 5-Minute Preflight Runbook" describes itself as an operational convention that is recommended, and it says plainly that it is not a required skill file. The entrypoint for the skill is `SKILL.md`. The runbook is part of the Zoom plugin, a Claude plugin for planning, building and debugging Zoom integrations, which lives under `partner-built/zoom-plugin` in Anthropic's `knowledge-work-plugins` GitHub repository. Its purpose is timing: you go through it before deep debugging, so that basic matters such as credentials and lifecycle order are confirmed first.